**I've just inherited an Agentforce agent and have no idea how it's put together. Can anything in the Agentforce ADLC plugin write up its structure for me?**

Yes, that is the job of the `agentforce-architecture-analyze` skill in the Agentforce ADLC plugin on the Claude marketplace. It produces a declared architecture snapshot for one Agentforce agent at a time. The snapshot covers the agent's planner, topics, actions, flows, Apex, prompt templates and NGA plugins. From that, the skill renders a human-readable architecture document together with Mermaid output. The snapshot is of the architecture as declared; production behavior from session traces is handled by a different skill in the plugin, `agentforce-observe`.